**`event_deltas%5B%5D` in a thread stream URL**

`event_deltas%5B%5D` is the URL-encoded spelling of `event_deltas[]`, the parameter that turns on live previews in Claude Managed Agents (beta). The session-level stream accepts it, and so does each thread's stream. Adding it to a subagent's thread stream delivers that subagent's text as the model generates it:

```
GET /v1/sessions/{sid}/threads/{tid}/stream?event_deltas%5B%5D=agent.message
```

Only plain assistant text is previewed. The subagent's reply to its coordinator travels as `agent.thread_message_sent` and never produces deltas.